The Jotform Sign listing in the Claude marketplace presents the plugin as suited to creating contracts, onboarding paperwork, consent forms, and other documents that require signatures, without starting from scratch. It also makes a claim about speed: contracts, agreements, forms, and approval documents can be created in minutes, according to the listing.